**The `user` role carries tool results**

The `user` role on the Claude Messages API holds more than what a person types. In a manual tool loop it also delivers the output of the tools that the application ran. That message goes directly after the `assistant` turn in which Claude requested the tools, and that turn is the `response.content` of the response that stopped with `tool_use`. In Python:

```python
messages.append({"role": "assistant", "content": response.content})
messages.append({"role": "user", "content": tool_results})
```

Here `tool_results` is what the application's own tool-running code produced.